A game studio's tools programmer, Tomasz, notices two symptoms after his build agent grows to 70 tools. There is less room left for logs and source files, and the agent picks the wrong tool more often than it did with 20.

Both symptoms are the problems that tool search in the Claude Agent SDK is meant to solve. The first is context efficiency: tool definitions take up space in the context window, and 50 of them can use 10-20K tokens that would otherwise hold actual work. The second is tool selection accuracy, which degrades once more than 30-50 tools are loaded at the same time.

With tool search, the agent looks through the catalog and loads only what it needs. It is on by default on supported models and platforms, so Tomasz should check that the `ENABLE_TOOL_SEARCH` environment variable isn't set to `false`, which loads every definition on every turn.